**Builder's Briefing: The TreppMCP Toolset and Its Shared Framework**

This briefing is for people who design agent workflows on TreppMCP, Trepp's connector for commercial real estate and structured finance intelligence.

**The inventory.** TreppMCP lists 16 tools. Two have names that start with `search_`, namely `search_bonds` and `search_properties_loans`. The other fourteen start with `get_`. In alphabetical order they are `get_articles`, `get_bond_pricing`, `get_bonds`, `get_comparables`, `get_deal`, `get_entity`, `get_financials`, `get_leases`, `get_loans`, `get_market_data`, `get_portfolio`, `get_proforma`, `get_property` and `get_usage_summary`.

**What the tools have in common.** All of them share a consistent schema. They also share common identifiers, which tie property data, loan data and securitization data together. Trepp attributes two benefits to this arrangement. Workflows with several steps compose naturally, and results from different domains reconcile with one another.

**How the toolset changes.** Trepp presents the connector under the phrase "Built to grow." The company says it is continuously extending TreppMCP across its data, knowledge and analytics layers, the three layers that make up the connector. The 16 names above are therefore the tools listed now, within a framework that Trepp says accepts new ones.

**What that means for existing work.** New tools plug into the same framework as the current ones, according to Trepp. On that basis the company states that "the workflows you build today carry forward as coverage deepens."